**Caching is on, inputs are trimmed, and my agent's sessions still run long. Which extra context lever moved the cost in real tests?**

The prune and compaction did. On August 19, 2026, Anthropic took a Claude Sonnet 5 issue-triage agent that already had prompt caching and input trimming (image resizing and tool search) on, then added one lever at a time, three runs per setting. On the long variant of the job, which cost $1.09 USD a run with no lever, the prune, which rewrites oversized search results, cost 39% less. Compaction cost 32% less. Context editing, which clears tokens from the prompt past a threshold, cost 4% more. Anthropic counts any change under 10% as no change, so context editing was effectively neutral there.